**Q: Say we have several old NCRs on a part but nobody ever filed corrective action records for them. How does the claude-for-manufacturing plugin want that recorded?**

The plugin's nonconformance report (NCR) contract handles this case with two fields together. Because there are no CAPA (corrective and preventive action) records to judge, `recurrence` is `no_searchable_history`, while `prior_ncrs_found` is above zero:

```yaml
recurrence: no_searchable_history
prior_ncrs_found: 4
```

The NCR then states both points, that earlier NCRs exist and that nobody can say whether a fix held. The contract's sample wording is: "4 prior NCRs on this part; no CAPA records, so whether a fix held cannot be judged."